**Add from Google Drive** is the menu option that attaches a Drive file to a Claude chat. To reach it, select **+** at the lower left of the message box and then **Connectors**. Search for the file by name or select it from the list, then write the question and send it. Some menus have no **Connectors** row; in that case select **Plugins**, then **Files**, then **Add from Google Drive** if it's listed. When the list has no search box, type the file name in **Search plugins**, in the **Plugins** list.